**Glossary: identifiers used when connecting AWS KMS to Claude CMEK**

With customer-managed encryption keys (CMEK), Claude Platform or Claude Enterprise uses a key from the customer's AWS KMS. The setup passes around several identifiers that are easy to confuse.

**Anthropic organization ID.** A UUID, written without the `org_` prefix. Claude Console users copy it from https://platform.claude.com/settings/organization. In claude.ai it is on the **Organization and access** page, under **Organization settings**. The person who creates the key in AWS must be given this value.

**`<ORGANIZATION_UUID>` and `<AWS_ACCOUNT_ID>`.** The only two placeholders in the key policy template. The first receives the Anthropic organization ID, and the second receives the customer's AWS account ID.

**Encryption context condition.** The clause that ties Anthropic's encrypt and decrypt access to one organization. Its operator is `StringEquals` and its value is an array:

```json
"Condition": {
  "StringEquals": {
    "kms:EncryptionContext:anthropic:org_uuid": ["<ORGANIZATION_UUID>"]
  }
}
```

A policy without this clause fails verification.

**Anthropic's role ARN.** The IAM principal that is granted use of the key: `arn:aws:iam::915198916910:role/anthropic-cmek-client-us`. The only trustworthy origin for it is Anthropic's published setup page for CMEK with AWS KMS. An ARN delivered in an email or a chat message is never to be used.

**Key ARN.** The identifier of the finished KMS key, which travels in the opposite direction from the organization ID: the person who adds the key in Claude needs it. In the AWS KMS console, open the key under **Customer managed keys** and copy it. With the AWS CLI, read `KeyMetadata.Arn` from the output of the create command.